Diego works mostly with Google Cloud, and he is contributing a new configuration option for it to the Anthropic Terraform provider. His code is written, and he asks whether any other file in the repository has to change along with it.

One does. A contributor who adds a provider setting for AWS or Google Cloud should add an entry to `tools/tfcompat/seeds.json` in the anthropics/terraform-provider-anthropic repository. That file is an input to tfcompat, the breaking-change check that the `breaking-changes` CI job runs on every pull request. The command for running the check locally passes it through the `-seeds` flag:

```sh
go run -C tools/tfcompat ./cmd/tfcompat -seeds "$PWD/tools/tfcompat/seeds.json" "$PWD/../base" "$PWD"
```

Diego therefore adds an entry for his Google Cloud setting to `seeds.json`. The same step applies to a new AWS setting.